**What the MCP Tasks extension does**

The Tasks extension, defined in the Model Context Protocol proposal SEP-2663 (created 2026-04-27, status Final), changes how a server may answer a `tools/call` request. Instead of sending the final result, the server can reply with a task handle, an asynchronous reference to the work in progress. The client later obtains the eventual result by polling. SEP-2663 records the design as accepted, and the current MCP specification governs anything that changed afterward.